**Confining cluster commands to one context, namespace or partition**

So that a Claude Code session never acts on whatever Kubernetes context is currently active, it writes `--context <ctx> -n <namespace>` on each `kubectl` call. A pod inspection, for example, takes this form:

```
kubectl --context <ctx> -n <ns> describe pod <pod-name>
```

The Slurm equivalent is naming the partition whenever `sbatch` is run, and commands scoped to the whole cluster are never issued. Binder Gauntlet's cluster guide, in Anthropic's anthropics/life-sciences repository, gives this requirement the name "Stay in the box."